**Reading the hint in Google Cloud and Foundry authentication errors**

`Google Cloud authentication failed` and `Microsoft Foundry authentication failed` are the stable parts of two Claude Code error messages. What follows each leading phrase includes an action hint in the middle, and that hint varies with your setup. One version of it changes what you should do: when it says credentials are managed by this environment, the app that launched Claude Code owns the credential. The usual fixes don't apply in that case, and you should retry or contact your administrator.